# Worked example: dividing text between `description` and body in an Agent Skill

An author is writing a skill for PDF work in the Agent Skills format. The skill's `SKILL.md` file offers two places for prose: the required `description` field in the YAML frontmatter, and the Markdown body beneath it.

**The description, first draft.** The author writes "Helps with PDFs." This satisfies the hard limits, since the field must be non-empty and no longer than 1024 characters. It is still poor. A description should say what the skill does and when to use it, and should carry specific keywords that help agents identify relevant tasks.

**The description, second draft.**

```yaml
description: Extracts text and tables from PDF files, fills PDF forms, and merges multiple PDFs. Use when working with PDF documents or when the user mentions PDFs, forms, or document extraction.
```

The first sentence lists the operations. The second gives the trigger and supplies keywords such as PDFs, forms and document extraction.

**The body.** Detailed instructions go after the frontmatter, where no particular format is imposed. The author follows the recommended sections and writes one heading for step-by-step instructions, one for examples of inputs and outputs, and one for common edge cases.

**Trimming.** The section on form filling turns out to be long. An agent that decides to activate this skill loads all of `SKILL.md`, including that section, even when the task is only a merge. Splitting longer content into referenced files is the suggested remedy, so the author moves the form-filling detail into its own file and leaves a reference to it in the body.